Adaeze runs a PHP service that drafts product descriptions for an online shop. When a call to Claude fails, her code matches words in the exception message to guess what went wrong. When a response ends early, she has little structured information to log. She also wants to sign in to Bedrock with a plain key.

Version 0.9.0 of the Anthropic PHP SDK (anthropic-sdk-php), released on 2026-04-01, addressed all three points. It added an error type field to `APIStatusException`, which she can check in place of string matching. It added structured `stop_details` to message responses, and it added API key authentication for Bedrock. One caution applies to newer code: as of 1.25.0 (2026-12-22), `stop_details` in the beta types is a union, so she checks its type before reading a refusal's fields.